A contractor starts at a manufacturing firm where office machines reach the internet only through the company's intermediary server. Her browser was configured for it on day one, but Claude Code can't connect from her terminal.

Claude Code reads two environment variables for this: `HTTP_PROXY` specifies the HTTP proxy server for its network connections, and `HTTPS_PROXY` specifies the HTTPS proxy server. She gets the addresses from the network team and sets both before launching:

```bash
export HTTP_PROXY="<http-proxy-address>"
export HTTPS_PROXY="<https-proxy-address>"
claude
```

The assignment lines print nothing on success, so she confirms with `echo $HTTPS_PROXY` in the same shell. Variables set this way last for the terminal session. Placed under the `env` key of a `settings.json` file, they apply every time `claude` runs.